Every morning, a novelist on Debian 12 opens the Claude desktop app and has to log in all over again. The app also shows the notice "Your sign-in won't be saved on this device".

Claude Desktop on Linux (beta) stores the sign-in in the desktop's keyring, such as GNOME Keyring or KDE Wallet. When the app can't reach an unlocked keyring, it doesn't save the sign-in and asks again at each launch.

In his case a keyring is installed but locked, so unlocking it is the fix. After this or any other keyring repair, the check is the same. He restarts Claude Desktop and signs in, then quits and launches it once more. If it opens with him still signed in, the repair worked.